**My Claude Duet invitation email finally came! I opened it on my laptop, though. What am I supposed to do next?**

Switch to your phone and open the invitation email there, then follow the setup steps for iPhone or Android. Use the Apple or Google account linked to the email address you gave on the waitlist, since access to Claude Duet is tied to that address. After that, open Claude Duet and sign in with your Claude account. If the app isn't there right away, wait a little, as it can take a few minutes to become available after you accept the invitation. The research preview requires a Pro, Max, or Ultra plan and an account in the US, India, Indonesia, Brazil, or Japan.